**Ending the silent gap for a Ruby tool class, and elsewhere**

A Ruby tool that accepts a whole file body leaves a Claude API stream quiet while the server buffers the parameter. If the tool is a `BaseTool` subclass, this line turns buffering off, and server validation with it:

```ruby
tool_options eager_input_streaming: true
```

Otherwise, the Ruby, Go, Java, C# and PHP SDKs expose the setting as a field on the tool param type. Depending on the language it appears as `eager_input_streaming:`, `'eagerInputStreaming' => true`, `.eagerInputStreaming(true)` or `EagerInputStreaming`.